**JSON Schema lets `$ref` point at a URL, so an MCP client will just download the referenced schema, right?**

Not automatically. JSON Schema 2020-12 does permit `$ref` to point at an absolute URI, but the Model Context Protocol (MCP) specification 2026-07-28 says implementations MUST NOT automatically dereference any `$ref` that resolves to a network URI. The rule also covers references that look local: a relative `$ref` such as `address.json` resolves to a network URI when it sits under an `https:` `$id`.

If a schema fails to validate because an external `$ref` is unresolved, it SHOULD be rejected rather than silently treated as permissive. Implementations MAY offer an opt-in mode that fetches non-local references, but that mode MUST be disabled by default.